A greenhouse-sensor company tuned its cluster long ago: node-level DNS on every node, plus a network policy that lets pods use cluster DNS. It now plans to send its agents' traffic through an outbound proxy and asks whether that setup can stay.

Parts of it must change before the egress gateway (`cma-egress`) of self-hosted Claude Managed Agents goes onto Kubernetes. Three cases call for preparing the cluster first:

- **Node-level DNS:** turn it off on the nodes that run sandboxes. A sandbox that can reach it fails its startup checks.
- **Your own policies that allow cluster DNS:** exclude sandboxes from those policies.
- **Azure Kubernetes Service (AKS):** meet the AKS requirements for `gateway` mode, the `egress.mode` value that turns on the sandboxes' side.

The company matches the first two cases, and the third applies only if its cluster runs on AKS.